On a fitness-tracker back end, a reviewer rejects a pull request because the new shell tool for Claude looks unfinished. It has no list of arguments, and its name ignores the team's preferred `run_shell`. The author was right to leave it that way. In the Claude API's Messages endpoint, the Anthropic-provided bash tool is defined by two required fields only:

```python
tools=[{"type": "bash_20250124", "name": "bash"}]
```

The `name` value must be exactly `bash`, so renaming it is not an option. An `input_schema`, the field that would describe a tool's inputs, is not supplied either. The bash tool is schema-less from the developer's side because its schema is built into Claude's model and can't be modified. Claude fills in the built-in input fields, `command` and `restart`, when it calls the tool. The Python snippet above is the complete definition.